A developer building a code-migration tool moves long conversion jobs onto the Claude Message Batches API. He wants each request to stop after a set number of minutes, so he plans to put a time limit in its `params`.

That option isn't open in batches: a batch request can't set `server_timeout_minutes` (`serverTimeoutMinutes` in the Java and PHP SDKs, `ServerTimeoutMinutes` in C# and Go). The field has to stay out of the request.

He also shouldn't count on the default server timeout as a fixed stopping point. With Resumable Messages enabled (beta, header `resumption-2026-10-08`), a batch request that reaches the default might continue running. Should it pause, nothing special is required: find `resumption` with `type` `available` in `stop_details`, then send its `token` back in a new batch along with the turn's earlier `content` blocks.